**A valid ID works on the Claude API but fails on Claude Platform on AWS**

Moving traffic from the Claude API to Claude Platform on AWS can turn a working `uprof_` ID into a `400` `invalid_request_error`, even though your company runs both organizations. Everywhere except Microsoft Foundry, validation can reject a request whose organization differs from the one the end-customer record came from. Ask your Anthropic account team to have the originating organization share its user profiles with the one now sending requests.